**Q: I'm fairly new to evals. If I run `/author-commerce-evals`, what do I end up with?**

You end up with an eval suite, meaning a set of test cases for your agent plus the tooling around them. `/author-commerce-evals` is one of four commands in the Claude Code plugin for Claude for commerce, Anthropic's open-source blueprint for shopping and merchant agents. The suite it builds has three parts:

1. A runner for the eval cases.
2. The first cases, written against your own catalog.
3. A replay gate for CI (continuous integration).

Because those first cases target your catalog, a furniture store gets cases about its own furniture rather than the fictional data in the blueprint's examples.